Removing an MCP tunnel in Claude Enterprise is a one-way operation made of four ordered steps: remove the connectors, stop the tunnel stack, archive the tunnel, and delete the stored credentials. Complete each step fully before starting the one after it. As long as the tunnel has not been removed, its tunnel stack goes on running, and the cluster or host still holds the tunnel's tokens and its certificate authority (CA).